**From 4,088 tokens to 928 for one photo**

A single photograph can take about 4,000 input tokens on the Claude API, because images are tokenized by pixel area at roughly one token per 28×28 patch. In Anthropic's cost optimization cookbook of August 9, 2026, a 2048x1536 claim photo plus a short prompt counted as 4,088 tokens, while a 960x720 copy with that prompt counted as 928. The token counting endpoint supplied both measurements. The technique behind the saving is called pre-downscaling: lowering the resolution on your side before the image goes into the request.